**How to check a clinic's deadlines before a semester handoff**

Law school clinic students turn over every semester. These steps use the `/deadlines` skill from the legal-clinic plugin, found in the GitHub repository anthropics/claude-for-legal, to review the deadline ledger at that point.

**Step 1: Run the report.** Invoke `/deadlines`. Because `--report` is the default mode, it reads `~/.claude/plugins/config/claude-for-legal/legal-clinic/deadlines.yaml` and builds a cross-case rollup. The top lines count active deadlines, overdue deadlines and those due in the next 7 days.

**Step 2: Work down the urgency groups.** The overdue group shows days overdue and is flagged for immediate attention. After it come deadlines due today or within the next 3 days, in 4-7 days, and in 8-14 days. Later deadlines are given as a count only, so expand them with this command:

```
/deadlines --report --horizon=30
```

**Step 3: Check who owns what.** The table by owner student shows each person's overdue, next 7 days, next 14 days and total active deadlines, and a matching table groups them by practice area. Read the unassigned list too, which flags any active deadline lacking an `owner_student`.

**Step 4: Close what no longer applies.** If a case settled, a motion was withdrawn or the client dropped the matter, run `/deadlines --close [id]`. This closes the deadline without completing it, and a `notes:` entry giving the reason is mandatory.

**Step 5: Run the handoff.** `/semester-handoff` reads the same yaml file, identifies every active deadline on departing students' cases, and carries them forward in each handoff memo.

Two other skills also take deadlines into account. `/status` includes a case's upcoming deadlines in its output, and `/supervisor-review-queue` prioritizes deadlines near their cutoff if formal review is enabled.